**Q: What do we actually have to decide to roll out Claude Enterprise? And can we just start with budgets, since finance is asking?**

There are five decisions in every Claude Enterprise rollout, and they belong in this order:

1. Structure & Identity
2. Access
3. Governance
4. Spend
5. Visibility

Starting with budgets means jumping to the fourth. The order matters because each decision scopes the ones that come after it. Spend caps, for example, attach to groups, and groups are defined in Structure & Identity. So settle your organizations and groups first, then what each group can reach, then who can build and share customizations, and then caps and measurement.